**Does a C# service have to build memory storage unaided?**

It does not. Persisting Claude's files between sessions requires a backend on the developer's side, and the C# SDK includes helpers for writing one. The same is true of the SDKs for Python, TypeScript and Java, four languages in total, where the help takes the form of classes or functions. The developer still controls where and how the files are stored, since the feature these helpers support, the Claude API memory tool, is client-side.